**The smooth display never came back, and nothing says why**

Fatima, a site reliability engineer, had two Claude Code launches crash on Monday. She skimmed past this line at the time:

```
Claude Code's fullscreen renderer has repeatedly failed to start on this machine
```

All week since, Claude Code has lacked mouse support, and it has printed no explanation at startup.

Both observations match how Claude Code treats two failed starts of fullscreen rendering, its research preview mode for flicker-free drawing with mouse support. After the second failure it prints that line, then keeps using the classic renderer and prints nothing about it in the later sessions. Restarting alone won't change this.

Two actions end the fallback: updating Claude Code, or running `/tui fullscreen` in a conversation. Fatima runs the command. Before v2.1.236, Claude Code kept starting in fullscreen after a failed start.